**Q: Someone told me Claude through Google Cloud is limited to Python and TypeScript, plus the `ant` command line. Is that the full list?**

That list is off in both directions. For Claude Models on Google Cloud (Google managed), the Anthropic client SDK covers eight languages:

- Python and TypeScript: `AnthropicVertex`
- C#: `AnthropicVertexClient`
- Go: `vertex.WithGoogleAuth()`
- Java: `VertexBackend`
- PHP: `Anthropic\Vertex\Client`
- Ruby: `Anthropic::VertexClient`
- Rust: `vertex::Client`

You can also skip the SDK and send requests with cURL, using a token from `gcloud auth print-access-token` after `gcloud auth login` or `gcloud init`. The `ant` CLI is the item to cross off, because it doesn't support Claude Models on Google Cloud (Google managed). For command-line work against this offering, use cURL.